**The `webhooks-2026-10-07` beta header**

`anthropic-beta: webhooks-2026-10-07` is the beta header that every Claude API request to update an organization webhook endpoint must include. An organization webhook endpoint is one that belongs to the organization instead of a workspace.

```
anthropic-beta: webhooks-2026-10-07
```

When the header is missing, `POST /v1/organizations/webhooks/{webhook_endpoint_id}` answers with `404`, exactly as if the API did not exist. The header alone is not enough, because Anthropic must also turn the feature on for the organization. Organizations with HIPAA readiness enabled do not have access.